Confirming that a change made by one tool is visible to another tool takes more than one test call. On an MCP (Model Context Protocol) server with `edit_document` and `read_doc_contents` tools, you would modify a document with the first and then read it back with the second, using an identical document ID such as `deposition.md`. This kind of sequential testing is supported by the MCP Inspector, the browser-based debugger in the Python MCP SDK.